**I put `fallbacks:` on `client.messages.create` for Claude Fable 5.2 in Ruby. A colleague says that's the wrong method. Who's right?**

Your colleague. Server-side refusal fallbacks, which name a model to use when a request is refused, are in beta, so the Anthropic Ruby SDK enables them on the beta messages call. Two pieces are needed: the beta header `server-side-fallback-2026-07-01` and the list `fallbacks: [{model: "claude-opus-4-8"}]`.

```ruby
response = client.beta.messages.create(
  model: :"claude-fable-5-2",
  max_tokens: 16000,
  fallbacks: [{model: "claude-opus-4-8"}],
  messages: [{ role: "user", content: "Summarize the key points" }],
  betas: ["server-side-fallback-2026-07-01"]
)
```

`betas:` is valid only on `client.beta` methods. This setup also depends on a provider with server-side fallback support.